The maintainer of a numerical library receives a change containing a formula that looks slightly off. Working out why would take her an hour of digging, and she wonders what an automated reviewer would do with it.

Greptile's code review agent, built on the Claude Agent SDK and running on Opus 4.5 at the time of Anthropic's case study, decides on its own what to investigate next. When it spots an unusual calculation, or a function that differs from similar ones across the codebase, it might examine git history to understand why something changed. It might trace a commit back to its original pull request to read the context, or compare the code against patterns elsewhere in the repository. CEO Daksh Gupta said, "It's acting like an investigative reporter or detective." Greptile already had the detective's tooling and wanted a powerful orchestrator for it.